**Q: Can Drive notify my app when a particular file changes? Separately, how do I see a file's labels?**

The Google Drive API v3 has an endpoint for each, and both appear in the endpoint reference of the google-drive-api skill (google-drive plugin, anthropics/claude-tag-plugins).

```
POST /files/{fileId}/watch
GET /files/{fileId}/listLabels
```

The first subscribes to the file's changes through a push channel. It comes with a condition: you need a publicly reachable webhook, so a receiver that can't be reached publicly doesn't meet the requirement. The second is a plain read that lists the labels applied to the file identified by `{fileId}`.